**Q: A coworker told me that setting up one of those Claude Connectors takes practically no time. Is she right, or should I block out an afternoon?**

She's right, going by Anthropic's description. In its October 31, 2025 article on the Model Context Protocol (MCP), Anthropic says that each Claude Connector takes just a few seconds to configure. Once configured, the Connector becomes part of Claude's working context. Connectors are pre-built integrations for apps such as Notion, Linear or Sentry, and they run on MCP, the open standard for linking LLMs to external systems. The few-seconds figure applies to these ready-made Connectors. Creating your own MCP server is a separate job, which Anthropic says takes some work.